An online shop already has a test suite that feeds customer questions to its Claude returns assistant and grades the replies. The team now wants repeated rounds of prompt improvement and wonders whether the suite has to be thrown out.

The claude-api skill's eval workflow keeps an existing runner, the program that executes the app on each case. Its template, `runner-scaffold.mjs`, is the starting point only when there is no runner to adapt. The shop's suite does need a check before the hillclimb loop starts, that loop being the round-by-round process of changing the app and re-measuring it. The suite should have the same properties as the scaffold, among them:

- rep-aware filenames with resume
- jittered backoff
- a per-case wall-clock ceiling
- a failure sidecar file
- a harness-integrity gate, the sha check on the runner and listed files